To save tokens on simple requests after a move from Claude Haiku 4.5, where a workload may have used no thinking or only a small budget, pick a lower effort level on Claude Haiku 5.5. The model then does less thinking and may do none when a request is simple. Deleting `thinking` from the Messages API request does not switch it off, because adaptive thinking is the default. Shutting it off fully requires the `disabled` type:

```json
"thinking": { "type": "disabled" }
```